**The `id` path parameter of Get Slack Channel**

`id` is the only path parameter of Get Slack Channel, the Claude API's beta endpoint for retrieving one Slack channel set up for Claude Tag. Its type is string, and its value is the channel's identifier, which starts with `slch_`. It fills the final segment of the route:

```
GET /v1/organizations/claude_tag/slack_channels/{id}
```

Whatever identifier is placed there selects the channel whose settings come back.